**Q: Can I just ask Claude Code to run my cloud CLI's login command for me? It'd save me from switching terminals. I'm on Linux with sandboxing on.**

Run login commands outside the sandbox instead. Claude Code's Bash sandbox hides certain folders, including credential folders such as `~/.aws`, from the shell commands that Claude runs. On Linux and WSL2, a file that a sandboxed command writes into a hidden folder can be discarded without an error. A login run there could lose the credentials it saved, with no message telling you so.

Logging in outside the sandbox doesn't expose the credentials to sandboxed commands. They stay hidden by default, so tools such as `aws` and `vault` still need a `sandbox.filesystem.allowRead` entry, which lets any sandboxed command read that location.